**The nftables runner egress rule and local listeners**

The nftables runner egress rule for Claude Code's self-hosted Agent Proxy (public beta) blocks a DNS resolver on port 53 but allows other local listeners on the runner's Linux VM. In its `runner` chain, port 53 and loopback port 22 are rejected before the remaining loopback traffic is accepted:

```text
meta l4proto { tcp, udp } th dport 53 reject
oif "lo" tcp dport 22 reject
oif "lo" accept
```

Because of that last line, you need to stop any local listener on the VM that forwards traffic.